An administrator sets up a build machine to test the company's Claude Code plugin. The test command quits before a single case runs, although it works on a developer's laptop. The build machine has an old operating system image with an old copy of git.

That git is the likely cause. `claude plugin eval`, the Claude Code command that runs a plugin against a suite of test cases, needs Git 2.31 or later whenever git is installed. With an older git it stops before running any case. The administrator can check with:

```bash
git --version
```

If the number is below 2.31, upgrading git to 2.31 or later meets the requirement. The condition applies only where git is present: on a machine with no git installed, `claude plugin eval` runs normally. Claude Code itself must be v2.1.269 or later.